**`claude plugin prune --dry-run`**

The `--dry-run` flag turns Claude Code's `claude plugin prune` command into a preview. It lists the orphaned dependencies, meaning auto-installed plugins that no installed plugin needs anymore, and removes none of them. The output finishes with `(dry run — nothing removed)`. If no orphaned dependencies exist, you get a line beginning `Nothing to prune`.

```bash
claude plugin prune --dry-run
```